**How the Research Desk checks that an analyst's JSON output is well formed**

A filing analyst agent in the Research Desk workshop (sample code in Anthropic's anthropics/cwc-workshops repository) has to deliver its results in two places: in `/mnt/session/outputs/scorecard.json` and, as identical JSON, in its final reply. Grading looks at whether that file is present and parses as one JSON object with all required fields in their documented types. That means numeric values stored as numbers, list fields no longer than their caps, and only allowed values for `guidance_tone` and `confidence`. In `research-desk/prompts/analyze_rubric.md`, these requirements form the criterion named "Scorecard delivered".